**`pass` and `warn`: releasing a waiting version**

`pass` and `warn` are the `content_scan` results that, together with `completed`, allow a waiting Claude Enterprise plugin version to be served while scanning is on. A waiting version is one that was stored without changing what members receive. After such a result it is normally served without anyone choosing it. No outcome is guaranteed, though: the scan may fail, or an upload may cancel the wait, and the version might never be served. Plugins API code should not poll for `served_version_id` to equal `latest_version_id`.